A developer who wants Claude to return exactly one token and no more can impose that limit in the API request itself. According to the evaluation output recorded in the Claude Cookbook's retrieval augmented generation (RAG) guide of July 2, 2024, the value to send is 1, and the parameter that takes it is `max_tokens`:

```json
"max_tokens": 1
```